**Q: I've used plenty of Claude plugins and like knowing exact tool names. Which NumbersGame Ramp tools handle searching and looking up records?**

Ten of the 16 tools in NumbersGame Ramp, the read-only Claude plugin that lets accounting firms read clients' Ramp businesses, are for search and lookup. Four are search tools:

```
ramp_search_bills
ramp_search_transactions
ramp_search_reimbursements
ramp_search_vendors
```

Three are get tools:

```
ramp_get_bill
ramp_get_bill_approvals
ramp_get_vendor
```

The last three are list tools:

```
ramp_list_gl_accounts
ramp_list_accounting_fields
ramp_list_vendor_credits
```

GL accounts are general ledger accounts. The plugin's listing describes the matching abilities as searching bills, card transactions, reimbursements and vendors, opening a bill with its approval chain, and listing GL accounts and accounting fields.